Keeping a copy of all Claude Cowork data takes one selection: "Export your Cowork data" on the card on the desktop home. Continuing a single Cowork task in Claude Code, which runs on the user's computer, is a different procedure with three steps:

1. With the task open, choose "Download task data."
2. Unzip what was downloaded and open that folder in Claude Code.
3. Resume with the task's context by running this command:

```
/port-task-data
```